**What `ant` does with a stdin document**

A stdin document, meaning a JSON or YAML request body supplied on standard input, is the `ant` CLI's mechanism for nested or multiline Claude API payloads. All of its fields are sent, including nested ones with no matching flag.

```bash
ant beta:agents create < body.json
```

(Agents are a beta resource, hence the `beta:` prefix.) The CLI also expands `@` file references such as `@./notes.txt`, reading the named file and placing its contents in the request. Any file readable by you can be named that way, so accept a document only from an origin you trust as much as your own command line.